Priya manages internal tooling for a logistics company, and her director has asked a narrow question about last Tuesday: how much artifact creation happened in the organization that day, and what kinds of content were involved? A single total would not be enough, because the director wants the activity separated by format.

The Claude API has an endpoint for this among its organization analytics endpoints, named Get Artifact Activity. It reports artifact-creation activity for a given day and breaks the result out by MIME type, the standard label that identifies a piece of content's format. That covers both halves of the director's question, the day and the kind of content.

Priya calls it with the HTTP method `GET` on this path:

```
GET /v1/organizations/analytics/artifacts
```

From the response she can report Tuesday's artifact creation for each MIME type separately.